Hired to automate staff changes at an insurance-claims software firm, a contractor finds Python snippets that invite people and change their roles through Anthropic's Admin API. Before copying them, he learns that the firm is a Claude Enterprise customer, not a Claude Console one.

That difference decides which code he should start from. The Admin API serves both kinds of organization, but its general examples for inviting people and for adding, changing, or removing members are written for Claude Console organizations. There they run with an access token in `ANTHROPIC_AUTH_TOKEN` and with `ANTHROPIC_API_KEY` unset. A Claude Enterprise organization uses the separate User management samples for these tasks instead.

The roles differ too. Claude Console has five organization-level roles (`user`, `claude_code_user`, `developer`, `billing`, `admin`), while Claude Enterprise has a different set that includes owners and a primary owner.